The customer support co-browsing guide in the partner-built Zoom plugin (anthropics/knowledge-work-plugins) illustrates Zoom Cobrowse, which lets agents view and assist a customer's browser, with three scenarios. The first is complex form assistance, such as a multi-step insurance application. The second is technical troubleshooting, where the agent uses the pointer to show a navigation path and no screen sharing software is needed. The third is onboarding new users, in which an onboarding specialist starts the session and the customer joins via PIN.